"Allow for a CA that you have no record of" is a step in the check of a Claude Enterprise MCP tunnel. It lets a certificate authority (CA), old or new, account for one certificate on the tunnel only if three conditions all hold. First, a case for an unprinted CA applies, such as a failed or unfinished replacement, a lost CA, or a return to the old CA. Second, a running proxy might still serve that CA. Third, you have no record of its fingerprint.